Ramp Router lets businesses bring their own provider accounts, according to its Claude Marketplace listing. A business can connect eligible accounts to the router through supported connections, and its Claude Platform organization is named as one such account. Two conditions apply: the account must be eligible, and the connection must be one that Ramp Router supports.